# Troubleshooting: Auto mode blocks every action it reviews

**Applies to:** Claude Desktop on 3P (third-party), while Claude Code's built-in safety check for Auto mode is still in use. Auto mode is the mode in which Claude decides which actions need approval.

**Symptom.** Each action that the safety check reviews is blocked.

**A known cause.** The provider refuses the model named in `autoModeClassifierModel`. This string key, available since 5.11492.0, picks the model for the built-in check until Anthropic ends that check. When the provider rejects the model, the check blocks everything it reviews.

**What to verify**

1. The value is your provider's own ID for an Anthropic model.
2. If you set `inferenceModels`, the model appears there and in any group's model list.
3. Your gateway accepts the check's model. The built-in check steps in until it ends, and its default model is `claude-sonnet-5`. With `autoModeClassifierModel` unset, Claude Code chooses the model.

**The setting seems to have no effect.** IDs for Claude Opus 5, Sonnet 5.5 and Opus 5.5 are ignored, so do not use those models here. The key also stops mattering after the built-in check ends: up-to-date versions of the app then no longer use this model to review actions.

**Choosing a replacement.** A weaker model may allow actions that the default would block, so take care when switching to one.

**Cleanup.** Remove `autoModeClassifierModel` after the built-in check has ended and everyone has updated the app.